SemVer 2.0.0, the semantic versioning specification, is the convention that the Anthropic Java SDK generally follows, but not without exception. Two kinds of backward-incompatible change may appear in a minor release of the package. The first kind touches library internals that are technically public yet were never intended or documented for outside use. The second kind covers changes that are not expected to affect the vast majority of users in practice.